**A `thinking` block at the end of a cut-off response**

Soon after a tool call or tool result, a Claude API response from a model such as `claude-fable-5-1` might end on `stop_sequence`, `max_tokens` or `model_context_window_exceeded`. The content may then finish with a `thinking` block that takes the place of the work left undone. Enabling Resumable Messages means that this block doesn't appear. The trailing block is a progress update, part of the beta feature of that name.